The target workspace for a customer-managed encryption key (CMEK) on Claude Platform on AWS has to meet two conditions: it has no key attached yet, and it is not the Default Workspace. A newly created workspace is the ideal choice. The reason is that any existing data stays under Anthropic's key after you attach your own AWS KMS key.